**I hold a commercial license, not a medical one. BoardWise is really just for doctors and nurses, isn't it?**

No, the intended audience is wider than healthcare. BoardWise, a read-only educational MCP server listed on the Claude marketplace, names five groups of licensed professionals as examples: nurses, physicians, pharmacists, social workers, and CDL holders. The list ends with "and others," so it is open-ended. The common thread is holding a professional license and facing a state licensing-board matter. Whatever the profession, BoardWise's responses are general educational information and not legal advice.